A candle maker is told that one scent name is too close to another company's brand. Renaming would cost little, and her attorney is inclined to just change it. The cease-desist skill in Anthropic's ip-legal plugin (claude-for-legal repository) lists this path as option A, comply quickly, among responses to an incoming cease-and-desist letter.

According to the skill, it fits when the claim is colorable (one a reasonable practitioner would make on the facts), compliance is cheap, and the fight isn't worth it. The tradeoff is that complying establishes a concession the sender may point to later, and it may embolden future assertions. The next step is to confirm compliance in writing and keep that confirmation narrow, without conceding the sender's broader theory.